A community radio station's volunteer has given a playlist agent file access, an outside calendar service and a homegrown tool for the studio's on-air log, with no approval rules written for any of them. He assumes the server is weighing each action for him.

It is not. In Claude Managed Agents, a permission policy decides whether a call runs, waits or gets evaluated, and an unset policy falls back by tool kind. The built-in `agent_toolset_20260401` and custom tools use `always_allow`, so they go ahead automatically. An `mcp_toolset`, here the calendar, uses `always_ask` and waits for a `user.tool_confirmation`. Server evaluation is the `auto` policy, which neither toolset kind starts on, so he has to write it in:

```json
{
  "type": "agent_toolset_20260401",
  "default_config": { "permission_policy": { "type": "auto" } }
}
```

That is the recommended setting for the agent toolset; the calendar can stay on its default.